**We have a scheduler that starts a Claude Managed Agents session every night with the same `vault_ids`. If I archive that vault today, will tonight's run just go ahead without credentials?**

No, tonight's run will fail. Once a vault (an end user's collection of stored credentials) is archived, future sessions that reference it fail. Sessions that are already running at that moment continue. The call is:

```
POST /v1/vaults/{id}/archive
```

Update the scheduler first so that its `vault_ids` list no longer contains the vault's ID, or contains the ID of a different vault. Archiving also cascades to the vault's credentials: their secrets are purged and the records are retained for auditing. Vaults are in beta and require the `managed-agents-2026-04-01` beta header.